**I already have 1024-dim `voyage-code-4` vectors saved. Can I just slice them to 256, or must I re-embed everything?**

Slicing works, with one more step. Voyage AI models with multiple output dimensions, such as `voyage-code-4`, produce Matryoshka embeddings, meaning coarse-to-fine representations inside one vector. Keep the leading dimensions, then normalize each vector again to unit length by dividing it by its Euclidean norm. Raise an error if a row's norm is zero, to prevent division by zero.

In Python with NumPy, where `embd` stands in for your stored vectors:

```python
import numpy as np
import voyageai

vo = voyageai.Client()
embd = vo.embed(["Sample text 1", "Sample text 2"], model="voyage-code-4").embeddings

v = np.array(embd)[:, :256]
row_norms = np.linalg.norm(v, axis=1, keepdims=True)
if np.any(row_norms == 0):
    raise ValueError("Cannot normalize rows with a norm of zero.")
resized_embd = (v / row_norms).tolist()
```